`tiktok-ads` is the TikTok component of the Social Ads by OG plugin in the Claude marketplace, listed as "TikTok Ads with Opus Growth". Its description covers campaigns, ad groups, ads, Spark ads from existing posts, video and image uploads, identities, pixels and events, lead forms, direct message and WhatsApp ads, and Smart+.